A podcast producer's developer has built a recorder that joins remote interviews from a Linux server with no screen or speakers attached. The program joins, but the code meant to receive sound is never called.

The Zoom plugin's troubleshooting guide for the Zoom Video SDK on Linux gives the cause of missing audio callbacks: PulseAudio is not configured. It points to the plugin's PulseAudio Setup page for the fix.

For audio on headless Linux, meaning a machine like this server, the guide says to use virtual audio. The app sets a virtual speaker and a virtual microphone on the session context:

```cpp
session_context.virtualAudioSpeaker = new VirtualSpeaker();
session_context.virtualAudioMic = new VirtualMic();
```

The developer therefore has two things to check: that PulseAudio is configured on the server, and that both virtual audio objects are assigned.